To have a dependable browser workflow recur without starting it by hand, the place to go is Claude Desktop. The workflow's prompt goes into a scheduled task, together with an extra line telling Claude to use Claude in Chrome, the Chrome extension for paid plan users. The task must be set to require the computer. If the computer is asleep, or if either Chrome or Claude Desktop is closed, the scheduled task does not work.